**Q: The setting "Enforce Required organization for Claude Console sign-in" has "Console" in its name, so I assume it's an Admin Console setting. What's the key?**

The key is `enforceConsoleSignInOrgList`, and the assumption doesn't hold. In Claude Desktop on 3P (third-party), this managed-configuration key belongs to the Connection category and has no Admin Console badge, the mark given to keys that also work with Admin Console deployments. The word "Console" in its name comes from "Claude Console sign-in" and is not that badge.

Plan on the usual delivery routes for it. Unless a label on its entry states an exception, a key goes in an MDM profile or the local configuration file, or is returned from a bootstrap server.